An identity engineer reviewing sign-in behavior sees Microsoft Graph tokens from Claude lasting far longer than an hour and asks whether a disabled account keeps access all that time.

The Microsoft 365 connector in Claude Desktop on 3P (third-party), the `microsoft365` entry in `managedMcpServers`, has a `continuousAccessEvaluation` attribute. Its default, `enabled`, requests Graph tokens that last up to about 28 hours but can be revoked within minutes. Setting `disabled` keeps one-hour tokens:

```json
"continuousAccessEvaluation": "disabled"
```

After a change, users sign in again.

Network-based protection depends on the tenant. With a Conditional Access policy on IP named locations or Global Secure Access compliant networks, a token presented from outside that network is cut off. A tenant without such a policy gets no network-based replay protection, so the engineer should check which policies exist before choosing a value.